A puzzle-game studio asks Claude for tests covering its prime-number helper. The developer's save routine expects a list of lines and loops over it, and the resulting file has one character per row.

New files in Claude's text editor tool (`str_replace_based_edit_tool` on the Messages API) come from the `create` command, which delivers the full content as a single string in `file_text`. Line breaks appear as `\n` in the JSON, and `path` says where the file belongs:

```json
{
  "command": "create",
  "path": "test_primes.py",
  "file_text": "import unittest\nimport primes\n\nclass TestPrimes(unittest.TestCase):\n    def test_is_prime(self):\n        self.assertTrue(primes.is_prime(2))\n"
}
```

The application writes that string to `test_primes.py` as one piece, with no looping or joining, and then reports back to Claude in a `tool_result` block.